A pull request at a furniture retailer changes one line: the bucket name in the CloudFormation stack that lets Anthropic write to the company's Amazon S3 bucket. Its author, who maintains the store's product description tool, figures that redeploying the stack is the quickest way to swap buckets.

The reviewer should reject it. The bucket is customer-owned storage for Enterprise Frontier Safeguards (EFS), a Claude Platform feature in beta. Updating the existing stack to point at a different bucket cuts off Anthropic's access to the old bucket, which still holds the retailer's data.

Instead, the new bucket gets its own infrastructure. With CloudFormation, that means a separate stack created just for it. With Terraform, it means a separate folder. The old stack or folder stays untouched. Once the new bucket is created and connected, the team selects it in each workspace that uses the old bucket and saves.